# Design note: Claude Managed Agents tooling in Anthropic CLI 2.15.0 and 2.16.0

Two December 2026 releases of the Anthropic CLI (`ant`) affect how a team plans its Claude Managed Agents setup.

## Resources on Amazon Bedrock

Support for Managed Agents on Amazon Bedrock arrived in 2.15.0 (2026-12-01). With `--bedrock-region` in use, `ant apply` reads the same files as it does elsewhere, but it manages only part of what those files can describe.

| Resource | `ant apply` on Amazon Bedrock |
|---|---|
| Agent | Creates, updates, archives |
| Memory store | Creates, updates, archives |
| Skill, environment, vault, deployment | Stops, because Amazon Bedrock doesn't have them |

## Values fixed at creation

Two fields are sent only on create: `execution_identity` on an agent and `backend` on a memory store. If a file later changes either one, `ant apply` refuses the change. Decide both values before the first apply to Bedrock.

## Attaching to sessions

Operators who know `ant beta:sessions connect` can use `ant beta:bedrock:sessions connect`, also new in 2.15.0. It attaches to a session on Amazon Bedrock and has identical flags and views.

## Worker concurrency

A separate change, in 2.16.0 (2026-12-03), concerned the worker commands that run tool calls, `ant beta:worker poll` and `ant beta:worker run`. Both gained `--max-concurrent-calls`. The default stayed at one call at a time. A value above 1 lets the tool calls of different session threads run in parallel, and a negative value does the same with no limit.